**Telling Claude Desktop on 3P where a plugin catalog is hosted**

A plugin marketplace can sit on GitHub, on a different git host, or on an HTTPS file host. GitHub repositories are identified as `owner/name` in `repo`. An address goes in `url`, as an HTTPS clone URL or the location of `marketplace.json`, stripped of credentials, query strings, and any `user@` ahead of the host name:

```json
{ "source": "url", "url": "https://plugins.acme.example.com/claude/marketplace.json" }
```

The hosting type itself, `"github"`, `"git"`, or `"url"`, belongs in the mandatory `source` field.